# Change plan: turning on a customer-managed key for Claude Enterprise

**Change:** add a Google Cloud KMS key as the customer-managed encryption key (CMEK) of a Claude Enterprise organization.
**Performed by:** an Owner or Primary Owner.

## Impact

Every user is affected. On Claude Enterprise the key covers the organization as a whole (Claude Platform, by contrast, attaches a key to a workspace), and adding it switches off or changes some features for everyone. Any rehearsal belongs in a separate organization.

## Rollback

None exists. The organization holds a single key, which can't be removed or replaced once added. If the key is deleted, Anthropic can't recover the data it protects.

## Procedure

1. In claude.ai, go to **Organization settings**, open **Data and privacy**, and find **Encryption keys**.
2. Click **Add key**.
3. Fill in a **Display name** and choose **Google Cloud KMS**.
4. Tick the checkbox confirming that you have read the CMEK documentation, and click **Continue**.
5. Confirm that the key in Google Cloud carries the **Organization label** displayed in the dialog box.
6. Paste the key's full resource name into **Key resource name**.
7. Last point to stop. Click **Add** only with approval in hand.
8. Allow up to 30 seconds for the check.

## Outcomes

- **Encryption key configured.** Click **Done**. Data written from that point forward is protected by the key.
- **The encryption key couldn't be added.** Identify the cause using Anthropic's fixes for Google Cloud KMS, then retry.

## Communication

After a successful result, tell users which features changed.